Three to five sentences go to the court's reasoning, "where the law is", while two to four cover only the facts the court relied on. One sentence explains how the case got to this court, and one more states the holding as yes or no plus the rule, answering an issue framed as a yes/no question. A portable rule for the outline is the takeaway. These length and content targets come from the default template of `/law-student:case-brief` in the law-student plugin of anthropics/claude-for-legal.